Privacy laws and regulations from around the world are weighed alongside what customers need when Anthropic shapes its handling of data privacy and security. The company assesses legal requirements and customer needs together, not one in isolation from the other. This joint assessment is part of the holistic approach to data privacy and security that Anthropic cites when asked how it deals with GDPR or related issues.